**Inference geo, scheduled deployments, session budgets: the Bedrock replacements**

The inference geo setting, scheduled deployments and session budgets are all unavailable in Claude Managed Agents on Amazon Bedrock (beta). Each has a replacement:

- For the inference geo setting, choose the location with the model ID's prefix, such as `us.`, `eu.`, or `global.`.
- For scheduled deployments, start sessions with Amazon EventBridge Scheduler.
- For session budgets, track each session's `usage` field (`Usage` in C# and Go) in your own application.